A wrapper script for a climbing-gym class-description tool has two blanks left to fill. It needs a credential for its HTTP client, and it should show the developer which account is in use before anything is sent to the Claude API. The developer has already run `ant auth login` with `ant`, the Claude Platform command-line tool.

Each blank has a matching `ant auth` subcommand:

```bash
ant auth status
TOKEN=$(ant auth print-credentials --access-token)
```

`ant auth status` reports the organization and workspace of the login, and it warns when an environment variable is overriding that login. `ant auth print-credentials --access-token` prints the active profile's access token, refreshing it first when it is expired or near expiry. The HTTP client sends that token as `Authorization: Bearer $TOKEN`, because `x-api-key` is only for API keys. In CI, Workload Identity Federation is used instead.